Mechanics at a delivery-van depot ask which vehicles are due for brake work and whether the parts are on the shelf. Mileage lives on one remote server and parts on another, so the developer runs two conversations and merges the answers by hand.

The MCP connector (beta) can reach several Model Context Protocol (MCP) servers in one Messages API request. Each server gets a definition in `mcp_servers` and its own MCPToolset, an `mcp_toolset` entry in `tools` that names it:

```json
{
  "mcp_servers": [
    { "type": "url", "url": "https://mcp.example1.com/sse",
      "name": "mcp-server-1", "authorization_token": "TOKEN1" },
    { "type": "url", "url": "https://mcp.example2.com/sse",
      "name": "mcp-server-2", "authorization_token": "TOKEN2" }
  ],
  "tools": [
    { "type": "mcp_toolset", "mcp_server_name": "mcp-server-1" },
    { "type": "mcp_toolset", "mcp_server_name": "mcp-server-2" }
  ]
}
```

Both servers keep their own URL and token. The request also needs one MCP beta header that the platform accepts, such as `mcp-client-2026-11-21`.